Turning `speed: "fast"` on or off in a Claude Messages API request sends traffic to the same endpoint either way; only the inference gets faster. That is why the speed choice has no bearing on whether zero data retention, abbreviated ZDR, applies. Fast mode is a ZDR-eligible feature, subject to one exception to keep in mind: Covered Models come with restrictions.